A ticketing platform's agent patches failing payment tests and has a stronger Claude model available for help. It almost never asks, even on tasks that it ends up failing.

Two remedies apply when an executor, the model that runs the loop, seldom calls the advisor tool (beta) on Claude Platform. The first is a system prompt that asks for consultations; Anthropic suggests such prompts for coding and agent tasks. Add one, then measure the consult rate again, because the prompt is no guarantee: on 20 SWE-bench Pro problems, the suggested prompt made no clear difference for Claude Sonnet 5.5. The second remedy concerns effort. If the consult rate collapsed after someone lowered the executor's effort, restore it. Meanwhile, the tool's definition costs about 1,000 prompt tokens per request whether or not it is used.